A mobile developer has a mockup in one folder, a spec in another and a log of build decisions in a third. Her team lead wants one thing to read in chat before agreeing to ship. Thariq Shihipar, member of technical staff at Anthropic, supplies an example prompt for Claude in the pitches and explainers part of "A field guide to Claude Fable 5: Finding your unknowns," dated July 6, 2026:

```
Package the prototype, the spec, and the implementation notes into a single doc I can drop in Slack to get buy-in. Lead with the demo GIF.
```

Three inputs go in: the prototype, the spec and the implementation notes, which are the temporary file where Claude Code tracked its decisions during the build. One document comes out, sized for Slack and opening with the demo GIF. Shihipar's aim with such documents is faster understanding and faster approvals.